A nightly import job for a software-procurement catalog keeps failing on the same record. Its validator rejects empty cells, and one row about Anthropic's health-regulation status arrives with a dash where explanatory text should be. The developer suspects a scraping bug and considers copying in text from the neighboring column.

Nothing was lost. For the Claude Messages API endpoint `/v1/messages`, the HIPAA status is "Eligible", and no further details accompany it. The neighboring column describes a different program, zero data retention, which has its own detail text ("Standard API calls for generating Claude responses") and its own qualifier that restrictions apply to Covered Models. Pasting either into the HIPAA cell would attach wording that Anthropic gives only for zero data retention.

The developer should make the details field optional and store the HIPAA record for `/v1/messages` as status "Eligible" with empty details.